**Does my Claude API application need a system prompt?**

A system prompt is a string sent with a request to customize how Claude responds to users. The questions below help decide whether to write one.

**Is a generic answer acceptable?** Take a student who asks how to solve 5x + 2 = 3 for x. Given no system prompt, Claude immediately lays out the whole solution, step by step. Such a reply might be helpful, yet it does not push the student to think the problem through. If that matters for the product, the default response is the wrong fit.

**Does the product call for a particular tone, style or approach?** Those three things are what a system prompt shapes, so that answers match the use case instead of being generic.

**Can you list what the assistant should and should not do?** A math tutor chatbot has a clear list. It should offer hints at first in place of full solutions, be patient while going through each step with the student, and use solved versions of similar problems as examples. It should not state the answer straight away, nor send the student off to a calculator. Under a math tutor system prompt, Claude responds to the same equation with a guiding question like "What do you think would be a good first step to isolate x?"

**Must behavior stay consistent with the application's purpose?** System prompts are essential for applications that need to behave consistently and appropriately for what they were built to do, because they turn generic AI responses into specialized, role-appropriate interactions.